**Are all Claude connectors web-based?**

*I assumed every Claude integration was some cloud thing running over the web. A colleague mentioned a "desktop" kind. Is that real?*

Your colleague is right. Claude has two connector architectures. A connector links Claude to an external tool or data source, and it can be either a web-based connector or a desktop connector. The web-based kind uses Remote MCP, meaning MCP (an open standard) served from a remote server. Desktop connectors are the second architecture. Claude's pre-built web connectors belong to the Remote MCP group. When planning integrations for a Claude Enterprise rollout, expect to choose between these two architectures instead of assuming that web is the only option.